Environment, runner, and session are the three required parts of Claude Code self-hosting, a public beta for Team and Enterprise plans. An environment is a named destination that cloud sessions can be sent to; the organization creates it in claude.ai admin settings, and it groups a set of runners. A runner is a program on hosts inside your network that executes sessions, the same idea as a self-hosted CI runner. A session is one Claude Code task that a developer started.